Robot controllers, label printers and an order-lookup MCP server all share one private network at a warehouse automation vendor. The developer giving Claude Enterprise access to order lookups worries that a crafted request could make the forwarding component call some other machine.

That attack is server-side request forgery. The Claude Enterprise MCP tunnel's proxy, `mcp-proxy`, has a setting to protect against it: `upstream.allowed_ips` in `config/mcp-proxy.yaml`. Set it to the narrowest IP ranges that cover the servers you route to.

The reference Docker Compose config shows `10.0.0.0/8`, which is much wider than this vendor needs. Its only routed server sits at `10.0.12.7`, so one address is enough:

```yaml
routes:
  orders: http://10.0.12.7:9000
upstream:
  allowed_ips:
    - 10.0.12.7/32
```

With several routes, the listed ranges together have to cover every routed server.